**Should I touch the client's retry settings for long background jobs?**

*My plan is a plain `anthropic.Anthropic()` for a loop where Claude's tool calls run for minutes in the background. The defaults are usually fine, aren't they?*

This is a case for changing one of them. By default the SDK client retries a failed request 2 times. In an async tool loop, where you call the Messages API while a slow tool is still working, a short API overload could use up those retries and end the loop in the middle of a running call. Anthropic's Python example raises the limit when it creates the client:

```python
import anthropic

client = anthropic.Anthropic(max_retries=10)
```

A failed request then gets up to 10 retries, so a brief overload doesn't take the loop down.